Some apps have no choice about which model carries out the work: it has to be a cheap one, or one that is not Claude. Here a strong model can earn its cost by writing a plan in one call at the start and then staying out of the run entirely. Eval-driven cost searches for Claude apps usually skip teams of models, but this constrained-executor case is a documented exception that justifies a preflight check of a multi-model topology.